"Choose the Surface" is the part of the Zoom plugin's Contact Center Integration guide where the developer decides where a Zoom Contact Center integration will run. Three options are given: a Contact Center app in the Zoom client, a website embed, and native mobile. The Zoom plugin is a partner-built Claude plugin found in the GitHub repository anthropics/knowledge-work-plugins.